**Q: Want to hack on the QuickDesign CLI itself. Local setup steps?**

Clone the repository, install, build and link. Running `npm link` makes `quickdesign` available on your PATH. Then point the CLI at a local BFF (the QuickDesign backend) by setting `QUICKDESIGN_BASE_URL` to `http://localhost:3001` and `QUICKDESIGN_TOKEN` to your local Supabase JWT.

```bash
git clone https://github.com/ottasilver/quickdesign-cli
cd quickdesign-cli
npm install
npm run build
npm link

export QUICKDESIGN_BASE_URL=http://localhost:3001
export QUICKDESIGN_TOKEN="<your local supabase jwt>"

quickdesign whoami
quickdesign spy brands --search anything --limit 3 --human
```

The first variable overrides the default API base URL, `https://app.quickdesign.io`, and the second takes precedence over the token stored in `auth.json`.